Priya, a backend developer, notices that Claude Code feels off after a week of tinkering with her setup. It opens and accepts prompts, but she can't tell whether the trouble lies in the install, a setting she changed, an extension she added, or an overloaded conversation. She starts reverting changes one at a time.

A faster first move is available inside the running session:

```
/doctor
```

The `/doctor` command runs an automated check of four areas: the installation, the settings, the extensions, and context usage. It suits exactly the case where she is unsure which kind of problem she has. When it finds something, it proposes fixes that it can apply itself, and it applies them after she confirms. Because `/doctor` is typed within a session, it requires that Claude Code starts; otherwise she would run `claude doctor` from her shell.